**Multiple Xcodes installed. Quick way to see which one Claude's iOS Simulator pane will pick up?**

Run this in Terminal:

```bash
xcode-select -p
```

The command prints the Developer folder of the currently selected Xcode install, for example `/Applications/Xcode-26.4.app/Contents/Developer`. That output answers your question, because the iOS Simulator pane in Claude Code Desktop, a public beta feature on macOS that shows your app running in Apple's iOS Simulator beside the conversation, uses the install that `xcode-select` points at. In the example output, the selected install is `/Applications/Xcode-26.4.app`. If you changed the selection recently, quit and reopen Claude Desktop so the pane uses the new one.